Helena has inherited a Mac video app for a chain of music schools. Calls to the Zoom Video SDK are scattered across a dozen view files, and she wants a target structure before she starts cleaning up.

Design guidance in the partner-built Zoom plugin, published in Anthropic's knowledge-work-plugins GitHub repository, addresses this for Zoom Video SDK macOS apps: "Centralize SDK access in a coordinator/service boundary." One component owns contact with the SDK, and the rest of the app goes through it.

The plugin's architecture names that component the Session Coordinator. AppKit/SwiftUI views talk to it, it calls the SDK and a Token API, and the SDK's delegate/event stream returns to it. For Helena, the refactor means moving each SDK call out of the views and behind the coordinator, so that the views speak only to the coordinator.